**Oversized bodies and conflicts when publishing plugins**

A request body larger than 200 MB is too big for a plugin upload, and one larger than 32 MB is too big for marketplace validation. The Plugins API, for Claude Enterprise organizations, answers both with `413`. Other refusals have nothing to do with size. The name may already be in use, a conflicting upload may still be running, or the version's `content_scan` may read `processing`. Each of those situations returns `409`.